`MCP_PROTOCOL_NEGOTIATION=legacy` is the opt-out for a default that Claude Code changed in version 2.1.299. In that release, MCP connectors in cloud sessions and in Remote Control began negotiating MCP protocol version 2026-07-28 by default on installs that fetch no flags. The `legacy` value opts out of that default:

```
MCP_PROTOCOL_NEGOTIATION=legacy
```